# Design Note: Network Conditions That Stop /ship on GitLab, Bitbucket, and Azure DevOps

Claude Code's `/ship` command opens a merge request or pull request and then runs a watch, Claude's ongoing work on that request. Four network-related conditions can get in its way, and each has its own message, so a team can tell them apart.

**Certificate trust.** A self-hosted GitLab or Bitbucket server may use a certificate signed by the company's own certificate authority (CA). Claude Code then reports `because it doesn't trust the server's certificate`. The remedy is to set `NODE_EXTRA_CA_CERTS` to that CA's file and restart Claude Code.

**Settings and policy.** `Claude Code's network settings, your organization's policy` signals that a setting or a policy stopped the web API call. Two examples are the host appearing in `sandbox.network.deniedDomains` and a managed domain allowlist that leaves out `api.bitbucket.org`. A developer edits a network setting only with the agreement of whoever set it, and pushes the branch by hand otherwise.

**The sandbox.** `Nothing pushed: the sandbox is on` and `Claude Code's sandbox is on, and` both mean that the sandbox is blocking the code host or the watch. The developer either takes the step given in the message or pushes the branch manually.

**Redirects.** `Couldn't reach` and `didn't answer, or it has no branches yet` can come from a host that redirects the remote's address. The check is:

```
git ls-remote <remote>
```

If it prints `warning: redirecting to` with an address, the developer runs `git remote set-url <remote>` with that address and tries `/ship` again. If it doesn't, the developer follows any steps in the message or pushes the branch by hand.